`mail.from` is a required email setting in self-hosted Claude Managed Agents. It holds the address that the server's emails come from, and its environment variable is `CMA_MAIL__FROM`. The value can't include a display name, so it consists of the address alone, as in this settings file entry:

```yaml
mail:
  host: smtp.example.com
  from: cma-server@example.com
  recipients:
    - alerts@example.com
```